A machine-parts distributor wants all of its branches to use a catalog-search assistant on the distributor's own Claude bill, after one sign-off. The assistant's developer wonders whether to ask the distributor for some ID from its side.

Three parameters in the pushed authorization request (PAR) of Claude Platform OAuth (beta, subject to change) describe such a connection:

```text
connection_type=organization_shared
connection_auth_target=platform
user_profile_id=<ID of the profile that represents the distributor>
```

With `organization_shared`, an administrator approves the connection for a whole organization. The value `platform` means that the connection's requests route to the owner of the OAuth app. The `user_profile_id` comes from the developer's side: it identifies a user profile in the developer's own organization that represents the customer. An archived profile doesn't qualify.